The WorkOS plugin listing in the Claude marketplace states that WorkOS AuthKit can be set up without a WorkOS account. According to the listing, the following command provisions an environment, and the user can claim that environment later:

```
npx workos@latest install
```

Holding an account is therefore not a prerequisite for beginning an AuthKit setup by this route, as the listing describes it.